A Claude Tag agent can find out at runtime what a custom gateway offers if the gateway exposes a discovery route. A separate need is confirming only that a caller's token is valid and maps to a principal in the operator's system, which a readiness probe does. The `anthropics/claude-tag-wif-gateway-sample` gateway meets the first need with `GET /list-services` and the second at its root, through `GET /` or `POST /`. Its README presents the discovery route as one useful pattern for making a gateway discoverable to the model.